Jonas administers a small startup's Claude organization and needs to make a one-off edit to an encryption key record. Writing a program for a single change seems excessive, and he has a terminal open with an API key in `ANTHROPIC_API_KEY`.

A curl call to the Claude API's beta Update External Key endpoint does the job. It partially updates an external key config, the organization's CMEK record, identified here by `EXTERNAL_KEY_ID`:

```bash
curl https://api.anthropic.com/v1/organizations/external_keys/$EXTERNAL_KEY_ID \
    -H 'Content-Type: application/json' \
    -H 'anthropic-version: 2026-10-21' \
    -H "Authorization: Bearer $ANTHROPIC_API_KEY" \
    -d '{}'
```

He replaces `{}` with the fields to change, such as `{"display_name": "prod-us-key"}`, and omitted fields stay as they are. `display_name` is always editable. `geo` and `provider_config` are locked once a workspace references the config, and a Google Cloud key's provider and `key_name` never change.